**Anthropic profile (Claude Code)**

An Anthropic profile is a named credential configuration file that Claude Code can use to authenticate. Profiles live in the Anthropic configuration directory. On macOS and Linux the default location is `~/.config/anthropic`, and on Windows it is `%APPDATA%\Anthropic`. Because each profile has a name, such as `default`, you can select one by setting the `ANTHROPIC_PROFILE` environment variable. Claude Code ignores profiles in bare mode, in Claude Desktop, and in cloud sessions.